**Q: A colleague told me Anthropic's guidance on documenting slash commands says to lead with examples and explain afterwards. Is that true?**

It is. "Examples before explanations" is the second of five documentation principles in the command-development skill of the plugin-dev plugin, which glosses it as "Show, then tell". The full set for Claude Code slash commands is:

1. Write for your future self, assuming you'll forget details.
2. Put examples before explanations.
3. Use progressive disclosure, meaning basic information comes first and details remain available.
4. Keep it current by updating the docs when the code changes.
5. Test your docs by verifying that the examples actually work.